A founder of a small meal-kit business has heard that she can ask Claude about business figures using shared metric definitions. She wants to see how it works this afternoon, but the contractor who manages her database is away until next week.

She can still try the Motley AI plugin. A Motley account is required, and account holders have two options for data: connect their own database, or try Motley with demo data.

The demo data lets her begin without the contractor. She needs the Motley account and the plugin, which the Claude marketplace listing offers through its "Add to Claude" link. When the contractor returns, she can take the other option and connect the company's own database, so that questions run against her real business data.